When an MCP server goes silent in the middle of a tool call, Claude Code doesn't have to sit through the full `MCP_TOOL_TIMEOUT`. If no response and no progress notification arrive for a set number of milliseconds, the tool call ends with an error. This applies to HTTP, SSE, WebSocket, and claude.ai connector servers, and from v2.1.203 to stdio servers as well. It never applies to IDE servers or SDK in-process servers. The length of tolerated silence comes from the environment variable `CLAUDE_CODE_MCP_TOOL_IDLE_TIMEOUT`, which requires Claude Code v2.1.187 or later.

```json
{
  "env": {
    "CLAUDE_CODE_MCP_TOOL_IDLE_TIMEOUT": "120000"
  }
}
```